**End-to-end evaluation in the Claude Cookbook RAG guide**

The end-to-end evaluation in the Claude Cookbook guide "Retrieval augmented generation" (July 2, 2024) runs over 100 questions and prints running accuracy as it proceeds. In one recorded run, with Claude 3 Haiku generating answers and Claude 3.5 Sonnet judging them, it printed this line after about 6.5 minutes, at roughly 6 to 7 seconds per question:

```
Processed 60/100 questions. Current Accuracy: 0.8167
```

Absolute values differ on current models. Running the evaluations in full can take a while and may hit rate limits, depending on usage tier.